The Principal Investigator gives a specific assurance under the second template compliance statement in Anthropic's clinical-trial-protocol skill (anthropics/healthcare): no deviation from, or change to, the protocol will take place without prior agreement from the Investigational New Drug (IND) or Investigational Device Exemption (IDE) sponsor and the funding agency, plus documented approval from the Institutional Review Board (IRB). One exception is written in, for cases where acting is necessary to eliminate an immediate hazard to trial participants.